A reviewer agent in Claude Managed Agents may need a stricter system prompt after it has been created. An agent is a persistent object referenced by ID, so the Java SDK changes it with an update in the beta namespace. The new prompt text goes into the params together with the agent's version, and the builder method that carries the text is `.system(...)` on `AgentUpdateParams`.

```java
var updatedAgent = client.beta().agents().update(agent.id(), AgentUpdateParams.builder()
    .version(agent.version())
    .system("You review code. Flag every missing test.")
    .build());
```

Agent objects are immutable per version, so this edit produces a new version.